A systems administrator inherited servers with names like `webprod01`, alongside a newer database host called `prod-db`. Both serve real customers. He runs Claude Code in auto mode, where a classifier reviews tool calls, and assumes that both hosts are recognized as production.

Only one of them is, by default. The classifier counts a host or namespace as a sensitive remote target, meaning something that its protective rules treat as high-risk, when `prod` or `production` is a whole word in its name. So `prod-db` counts and `webprod01` doesn't, because there the letters are part of a longer word. To cover the older naming scheme, he lists the hosts in the Sensitive remote targets entry of `autoMode.environment`, which names the namespaces, hosts, or containers that count as production:

```json
{
  "autoMode": {
    "environment": [
      "$defaults",
      "Sensitive remote targets: prod-db and webprod01"
    ]
  }
}
```